# Code Review Briefing: `state` Checks in Zoom OAuth Callbacks

This briefing is for reviewers of Zoom OAuth code and draws on the OAuth skill in the partner-built Zoom plugin for Claude, found in Anthropic's knowledge-work-plugins GitHub repository. The `state` parameter is a value stored before the redirect to Zoom and compared on return, guarding against Cross-Site Request Forgery (CSRF).

**Presence.** Any User OAuth or Device Flow implementation should use `state`; the plugin's best practices say to always do so for those flows.

**Quality and location.** Reviewers should confirm that the value is cryptographically random rather than a timestamp or sequential ID, and that it lives server-side in the session rather than in a client-side cookie.

**Reuse.** The skill lists reusing `state` as a common mistake. A value left in the session after verification can be used again:

```javascript
// Wrong: state remains in session and can be reused
if (state === req.session.oauthState) {
}
```

Deleting it on a match makes it one-time use:

```javascript
if (state === req.session.oauthState) {
  delete req.session.oauthState; // One-time use
}
```

**Order of operations.** The plugin also shows a `/callback` route that pairs `state` with PKCE, which protects against authorization code interception through a stored `code_verifier`. That route first compares the returned `state` with `req.session.oauthState` and answers HTTP 403 "CSRF detected" on a mismatch. Only after a match does it exchange the authorization code, along with the verifier, for tokens. It closes by deleting `req.session.oauthState` and `req.session.pkceVerifier`.